# Q&A: Project attachments in Anthropic's Compliance API

**Q: I'm fairly new to Anthropic's Compliance API. I've got the ID of a project and I want to see what's been attached to it. Which call gives me that?**

Use the List project attachments endpoint. It is a GET request, and the project you care about goes in the URL path as `project_id`:

```
GET /v1/compliance/apps/projects/{project_id}/attachments
```

Replace `{project_id}` with the identifier of the project, and the Compliance API lists the files and documents attached to that project. Both kinds of attachment are covered by this one endpoint, so the same call tells you about the project's files as well as its documents. Because the project ID is part of the path, each request is about one specific project.

**Q: Checking an assumption: `AttachmentListResponse` in the Compliance API is a single file-shaped type, right?**

No. For Anthropic's Compliance API endpoint that lists project attachments, `GET /v1/compliance/apps/projects/{project_id}/attachments`, the API reference defines the type as one of two alternatives:

```
AttachmentListResponse = ProjectFile or ProjectDoc
```

An `AttachmentListResponse` can therefore be a `ProjectFile`, or it can be a `ProjectDoc`. The two options line up with what the endpoint lists, namely the files and the documents attached to a project. Code that assumes every value is a `ProjectFile` would overlook the `ProjectDoc` case, so a client reading this type should be ready for either one.